**I've always figured restrictions and bans on a Claude user profile only mattered on the Claude API itself. We route traffic through Amazon Bedrock and Google Cloud, so those flags shouldn't touch us, should they?**

They can. A user profile represents one of your end customers, and both Amazon Bedrock and Claude Models on Google Cloud (Google managed) can refuse requests for a user profile that has an open restriction or ban. Your application should be ready for a refused request for that customer on either platform.

One more detail matters if you create the profiles in an organization on Claude Platform on AWS instead of the Claude API: user profiles there don't always report restrictions or bans.